**`attested_completed` and `attested_accepted_risk`**

These are the two passing `status` values of manual controls in Claude Compliance API Security posture results. The table sets them beside the other manual outcomes.

| Attestation in effect | `status` | `rating` | `attestation` |
| --- | --- | --- | --- |
| Completed (`completed`) | `attested_completed` | `passed` | Shown |
| Accepted risk (`accepted_risk`) | `attested_accepted_risk` | `passed` | Shown |
| Failed (`control_failed`) | `failed` | `failed` | `null` |

A manual control with no attestation in effect gets `not_attested`, or `attestation_not_enabled` where nobody can attest to it. Both carry the rating `not_attested`.